**When a hook endpoint is down or returns an error status**

An unreachable endpoint or a non-2xx status counts as a non-blocking error for a Claude Code HTTP hook, and a timeout cancels the hook, except on events like `WorktreeCreate` that define their own failure contract. Following a non-blocking error, Claude Code carries out the action unless that hook's failure blocks it. To have failed requests and error statuses stop the action, set `"onFailure": "block"` (v2.1.295 or later). The field does nothing on `Stop`, `SubagentStop`, `TaskCompleted`, and `TeammateIdle`.